**Having repeated work run automatically**

Work that comes around again and again does not have to be started by hand each time. A person can pick the schedule they prefer and have Claude carry out the job automatically on that schedule. This is done by setting up a recurring task in Claude Cowork. It is the scheduled way of using the product, as opposed to working alongside Claude to give input.